**Q: I'm an accountant looking at Pliant's connector for Claude. What are the actual tools for transactions, accounting setup and custom fields?**

Pliant is a corporate card and spend management platform, and its Claude marketplace listing includes four transaction and accounting tools: `attach_receipt`, `code_transaction`, `create_accounting_dimension` and `delete_accounting_dimension`.

It also includes six custom-field tools, which pair create, deactivate and delete with both fields and field options:

- `create_custom_field` and `create_custom_field_option`
- `deactivate_custom_field` and `deactivate_custom_field_option`
- `delete_custom_field` and `delete_custom_field_option`

The connector works within your existing Pliant permissions, and the listing says that changes require your approval.